One catch-all handler in a food-truck menu planner sends owners back to the approval page whenever the last linking step fails. Some owners loop through it repeatedly without success, and others are bounced by a brief network stall.

The code exchange in Linked billing, the Claude Platform OAuth beta for billing Claude API requests to customers, fails in ways that need different handling. This is the POST to `https://auth.claude.com/v1/oauth/token` that turns the authorization code into a connection.

An `unauthorized_client` result usually points at your own app's setup: it has no operator service account, it has no default workspace, or that workspace is archived. Check those settings first.

A timeout calls for something simpler. Send the same code once more, keeping in mind that the code expires after 5 minutes.